**Sanity check for a security review: if someone steals the authorization code in a Zoom PKCE flow, the code is useless to them on its own. Is that right?**

Yes, according to the PKCE guide in the Zoom plugin from anthropics/knowledge-work-plugins. An attacker who intercepts the authorization code and tries to exchange it is turned away by the Zoom OAuth server; the guide's flow labels the outcome "REJECTED: Missing verifier". The exchange needs the `code_verifier`, the random secret that the legitimate app generated and kept, whose SHA256 hash Zoom stored as the `code_challenge`. The attacker lacks that verifier and, even holding the intercepted code, cannot generate a matching one.